Claude Code's "No LLM gateway" error, when it follows use of agent view in a project whose settings set the gateway, is fixed through a settings file. Add `ANTHROPIC_BASE_URL` and the gateway's API key or token to the `env` block of either `~/.claude/settings.json` or `.claude/settings.local.json` in the background session's own project. A respawned session reads both files. Then, from any folder, run:

```bash
claude respawn <id>
```